Tokens that were billed at a small, model-dependent fraction of the input price on one Claude API request can be billed at 1.25x the input price on the next. The first rate is a prompt cache read, and the second is a write to the 5-minute cache. One cause of the jump is a change to the request that forces the affected portion of the prefix to be rewritten. That event is called cache invalidation.